Whenever Claude's answer is off target, a secondary school teacher deletes the conversation and types nearly the same request again, hoping for better luck. His worksheets sometimes come out well and sometimes don't, and he can't tell why.

The Claude 101 course on Claude Academy addresses this habit directly. A prompt is the request a person writes to Claude, and the course teaches learners to write clear prompts and to refine them when results miss. It also teaches how to apply the AI Fluency framework to get better outcomes from Claude. Effective prompting comes early in the course, right after the first conversation with Claude. The teacher needs only a Claude account on any plan, including Free, and no prior experience with AI assistants.